**The point after which going back is ruled out**

While a Claude Enterprise MCP tunnel is being switched to a new connect token on Helm, the previous token stays active, so returning to the previous Secret name is a valid fallback. That option closes when the Owner revokes the previous token, because an install of the tunnel stack disconnects when its token is revoked. From then on, check any earlier revision before restoring it, and avoid every rollback to a revision that names an old Secret.